Over several months, a research librarian at a publishing house has organized her work into projects, linked her tools, and built up a long history of conversations. When she hears that the assistant her company uses is changing shape, her first question is whether she will have to rebuild all of it.

She won't. Anthropic's October 23, 2026 announcement of the unified Claude experience for Claude Enterprise, which combines Claude chat and Claude Cowork into one Claude on web, desktop, and mobile, says that five things carry over: chats, projects, connectors, skills, and plugins. Her past conversations, her project setup, the connectors she linked, and any skills or plugins she uses move with her into the new experience.